The Admin API's beta sign-out for Claude Enterprise members, `POST /v1/organizations/users/{user_id}/sign_out`, does not unlink computers from Cowork. Any computer that was linked to Cowork before the request stays linked after it. What the request does end is the person's sign-in sessions, their trusted devices, and the OAuth tokens issued for the organization that sent it.